At a small rural school, one teacher covers both geometry and earth science. She asks Claude for an end-of-class check in each subject on the same afternoon. Anthropic's `k12-check-for-understanding` skill applies to only one of those requests.

The skill is for math only. Its list of covered areas is arithmetic, fractions, ratio and proportion, geometry, algebra, functions, statistics and probability, calculus and CCSS-M codes, so the geometry request falls inside it. For ELA, science or social studies, the skill tells Claude to set it aside and help as it normally would, without naming the skill. The earth science request still gets help, only without this skill's procedure or any mention of it. Had her request left the subject ambiguous, the skill directs Claude to ask about it in Step 1, its clarifying step.